A developer embedding Zoom Virtual Agent in a web page may need to launch chat from a campaign or an entry ID, drive the controls from events, update user context, or deploy in a way that is safe under a Content Security Policy (CSP). The partner-built Zoom plugin for Claude, found in Anthropic's knowledge-work-plugins repository on GitHub, groups those four topics into one skill. That skill lives at `partner-built/zoom-plugin/skills/virtual-agent/web/SKILL.md`, carries the heading "Zoom Virtual Agent SDK - Web", and is named `virtual-agent/web`.